**Claude Opus 5.6 and Claude Sonnet 5.6 share a version number, so I figured their reasoning is interchangeable mid-conversation. Am I wrong?**

You're half right, because the carryover works in one direction. Thinking blocks are the parts of a response that hold the model's reasoning, and you send them back with the conversation history. Blocks from Claude Sonnet 5.6 carry over to Claude Opus 5.6, which is the only other model they carry over to. A conversation that moves from Claude Opus 5.6 to Claude Sonnet 5.6 doesn't keep its reasoning.

In practice, escalating a hard turn from Claude Sonnet 5.6 up to Claude Opus 5.6 preserves the earlier thinking. Planning on Claude Opus 5.6 and then handing the work to Claude Sonnet 5.6 does not.